**Worked example: from old tables to a recurring report with Deepline**

Suppose a sales team keeps its target companies in tables outside Deepline and wants colleagues to see regular results. Three skills of the Deepline plugin, which is listed in the Claude marketplace, apply to this case.

The first task is moving the existing work. The team has a CSV of one table and screenshots of another. The `clay-to-deepline` skill accepts both, and a shared template or pasted column settings would also serve as input. From this material it migrates tables and workflows to Deepline. Nothing runs at the outset: the skill drafts Plays (Deepline's term for what is run to return results) and identifies missing logic before running anything.

Next, the team wants to follow what happens at its target companies. With those companies as a watchlist, `account-signals` tracks signals across them. The team could use it for funding rounds, hiring trends, company news or industry trends, and it could choose a daily Slack digest.

The last task is sharing results with a manager. The `build-view` skill is meant for cases in which results go to other people. It shares them through a view, which is a fixed URL on views.deepline.com showing what a Play returns. The manager opens the same address each time, and every run is kept as a version, so the view also works as a recurring report.